Where a commerce agent will be deployed decides which Claude for commerce path fits. To run the blueprint's shopping or merchant agent on Amazon Bedrock, on Claude Models on Google Cloud (Google managed), on Microsoft Foundry, or through your own gateway, choose the Messages API or Claude Agent SDK implementation. When the target is the Claude API, all three implementations are candidates, because the Claude API is where the Claude Managed Agents path runs.